Funding has shifted, and Carlos's team will barely touch its Model Context Protocol (MCP) SDK for the next quarter. He asks whether the support ranking it earned can be taken away.

It can, through the tier relegation process in SEP-1730, the MCP SDK tiering proposal created on 2025-10-29. Automatic validation catches a Tier 1 ("fully supported") SDK whose compliance tests continuously fail for four weeks, and a Tier 2 ("commitment to be fully supported") SDK with 20% of compliance tests continuously failing for four weeks. An SDK can also lose its tier when issues are not addressed within two months.

A quarter is longer than both limits, so Carlos should assign someone to fix failing tests within four weeks and address issues within two months. SEP-1730 is Final and historical; the current MCP specification and changelog govern later changes.